**Send Events with curl on the Claude API**

Send Events is the beta Claude Managed Agents endpoint that posts events to a session. The curl command below uses it on the Claude API to send one user message. It reads the session ID from `$SESSION_ID` and the API key from `$ANTHROPIC_API_KEY`, and passes the JSON body with `-d`.

```bash
curl https://api.anthropic.com/v1/sessions/$SESSION_ID/events \
    -H 'Content-Type: application/json' \
    -H 'anthropic-version: 2026-10-21' \
    -H 'anthropic-beta: managed-agents-2026-04-01' \
    -H "Authorization: Bearer $ANTHROPIC_API_KEY" \
    -d '{"events": [{"content": [{"text": "Where is my order #1234?", "type": "text"}], "type": "user.message"}]}'
```